The `init-artifact.sh` script in the web-artifacts-builder skill creates React projects that are compatible with Node 18+. It achieves this by auto-detecting and pinning the version of Vite, the tool through which the project's React and TypeScript setup is made. The skill is part of Anthropic's anthropics/skills repository and serves to build complex claude.ai HTML artifacts.

```bash
bash scripts/init-artifact.sh <project-name>
```